**Our Priority Tier contract with Anthropic has a few months left. I heard it was discontinued. Do we lose access now, and what about the new team that wants its own commitment?**

Your access continues. An organization with an existing Priority Tier commitment on the Claude API can keep using Priority Tier through its contract end date. What has stopped is sales: Priority Tier capacity commitments can no longer be purchased, so the new team cannot buy one, and service tiers as a whole are now legacy. If either team needs guaranteed capacity, the route is to contact Anthropic sales at https://claude.com/contact-sales.